When an organization outgrows its Claude API rate limits or its monthly spend cap, it has two ways to get them raised. An urgent need goes to Anthropic support at support.claude.com, which is able to raise limits. The Claude Console route starts at platform.claude.com/spending/rate-limits, the Rate limits page, where the option to use is labeled **Request tier increase**.